**Three example plugins compared: minimal, standard and advanced**

The plugin-structure skill, part of the plugin-dev toolkit for Claude Code in the repository anthropics/claude-plugins-official, ships three complete plugin examples. They are minimal-plugin.md, standard-plugin.md and advanced-plugin.md, and they differ in how much a plugin contains. In the table, "manifest" means the `plugin.json` file.

| Example | Kind of plugin | What it shows |
|---|---|---|
| minimal-plugin.md | Simplest possible plugin | A single command, a minimal manifest, and when to use this pattern |
| standard-plugin.md | Well-structured production plugin | Multiple components (commands, agents, skills, hooks), a complete manifest with metadata, a rich skill structure, and integration between components |
| advanced-plugin.md | Enterprise-grade plugin | Multi-level organization, MCP server integration, shared libraries, configuration management, security automation, and monitoring integration |

The step from minimal to standard is visible in two places. One command becomes four kinds of component, and the minimal manifest becomes a complete one with metadata. The advanced example lists integration with Model Context Protocol (MCP) servers among its topics, along with security automation and monitoring integration.

Together the examples run to about 8,000 words, which makes them the largest of the skill's three layers. The other two layers are SKILL.md, with about 1,600 words of core concepts and workflows, and the references, with about 6,000 words of detailed field references and patterns. The skill manages context through this layering, which its README calls progressive disclosure: examples and references are loaded only when the task needs them.